**Worked Example: Preparing for a Meeting with Google Drive and Claude**

Preparing meeting materials is one of four uses that the Claude marketplace's Google Drive listing names. The others are finding project notes, extracting spreadsheet data and organizing files spread around a Drive. The hypothetical case below touches three of the four.

A team lead has connected Google Drive to Claude and has a project review the next day. She remembers writing notes on the project but not what she titled them, so she describes the document to Claude. According to the listing, Claude can find specific documents even when the user doesn't remember the exact name.

Next she asks Claude to pull figures from a tracking spreadsheet and compare them with a slide deck and a PDF report. All of these fall within the formats the listing covers, since it says Claude can read and analyze Google Docs, Sheets, Slides and PDFs.

Finally she asks for a summary to be saved where she keeps her other files, which the connection supports because Claude can upload files directly to her Drive.

Behind such requests sit eleven tools, the named actions that the connection gives Claude. Judging by their names, `search_files` and `list_recent_files` suit the first step, `read_file_content` suits the second and `create_file` suits the third. The remaining seven are `copy_file`, `download_file_content`, `get_file_metadata`, `get_file_permissions`, `share_file`, `trash_file` and `update_file`.